**Q: So we've got Claude sorting incoming support tickets to the right teams. The ordinary ones go fine, but the odd ones get misrouted. Anything simple to try?**

Give Claude examples of those odd tickets. According to the Claude documentation used in the Claude Cookbook guide "Retrieval augmented generation" (published July 2, 2024), providing examples of edge cases can improve Claude's performance in routing support tickets. An edge case here is a ticket that doesn't fit your usual patterns. A practical way to apply this is to take several tickets that were misrouted and show them to Claude along with the destination each should have reached. The claim is that such examples can help, so check the routing results on your own tickets after adding them.